`tool_choice` values `any` and `tool` force a tool call in a Claude Messages API request. Claude Opus 5 accepts both, but Claude Fable 5.2 (`claude-fable-5-2`) rejects them with a 400 error, and so does Claude Mythos 5.2 (`claude-mythos-5-2`). Code migrating from `claude-opus-5` or `claude-mythos-5` needs one of two replacements. The first is `auto` combined with an explicit instruction to call the tool and tools declared with `strict: true`. The second is JSON outputs. Strict tool use and JSON outputs are unavailable for these models in organizations with customer-managed encryption keys.

```python
tool_choice = {"type": "any"}   # Before: 400 error on the new models
tool_choice = {"type": "auto"}  # After
```